Marcus, a systems administrator at a university research lab, takes screenshots of his organization's Claude settings every Friday so he can spot what changed. It is tedious and misses anything toggled midweek.

The Compliance API records these changes directly. In `GET /v1/compliance/activities`, the activity type `claude_organization_settings_updated` (object `ClaudeOrganizationSettingsUpdated`) is logged when organization settings were updated:

```
GET /v1/compliance/activities?activity_types[]=claude_organization_settings_updated
```

Each activity has an `updates` array whose entries describe the changed settings. Every entry carries its own `type`, drawn from 190 possible kinds. Examples include `name` for the organization name, `capabilities` for organization capabilities, and `redact_content` for the organization's content-redaction setting. Marcus's script can loop over `updates`, branch on each entry's `type`, and keep a fallback branch for kinds it does not handle individually.